**Forum reply: Safety Cases API reads on Claude Models on Google Cloud (Anthropic managed)**

> We use Claude Models on Google Cloud (Anthropic managed). Yesterday our requests to read flagged messages got 403. Today most work, but two return 404 and one comes back with `details.content` set to `null`. Is our access still broken?

Take the three symptoms separately.

The 403 points to your setup. On your platform, as on Claude Platform on AWS, a 403 on a message read (the request that reads a flagged message) means that you should recheck each step of the Safety Cases API's "Get access" procedure. Do the same if listing Safety Cases ever returns 401, 403, or 404.

For the two 404s, check the requests against the limits on message reads and retry later. If the errors last, several causes are possible on your platform, including these:

- The message was sent before message reads became available on the platform.
- The message has no stored copy.
- The message was sent with a user profile. On Google Cloud and AWS, that alone is a possible cause. Claude Platform differs: there the causes are a credential that can't read messages sent with a user profile, or an `anthropic-user-profile-id` header that doesn't match the message.

The empty response may share a cause with the 404s, because reading a message without a stored copy can yield either a 404 or a response with no content. Read `details.content_unavailable_reason.type` to find out. `not_captured` means that no copy was stored. `stored_copy_unavailable` means that Anthropic can't return the stored copy. Use your own logs to investigate that message.